**Who picks the moment to hand work off, my app or the agent?**

*I'm sketching a router that inspects each request and dispatches it to worker agents in Claude Managed Agents. Where does it plug in?*

Skip the router. In a multiagent session of Claude Managed Agents (beta), the coordinator agent receives delegation tools automatically and decides when to use them, so there is no orchestration code to write. You declare the subagents in the agent's `multiagent` block, and the `system` prompt can describe when to delegate. The client side stays the same: create one session and read one stream. In Python, with an existing coordinator `agent` and environment `env`:

```python
session = client.beta.sessions.create(
    agent=agent.id, environment_id=env.id, async_tools={"type": "enabled"},
)
```